**Q: I'd like my Claude Code mod to see incoming messages before Claude does and block some. Can I just allowlist by sender name?**

You can see and block them, but don't rely on the name: it is whatever the sender wrote. Handle the `session.receive` event, which fires when a message arrives for the session, before Claude reads it. The event carries `e.text` and `e.origin.kind`, with values such as `peer` or `peer-send-message` for another session or agent, `task-notification`, or `scheduled-trigger`. Return `next(e)` to pass a message through unchanged, or `{ consumed: reason }` to keep it from Claude:

```javascript
on('session.receive', async ($, e, next) => {
  if (e.origin.kind === 'scheduled-trigger') return { consumed: 'handled by the mod' }
  return next(e)
})
```